**Pairing your own ID with a request's parameters in a Rust batch**

Every prompt sent through Claude's Message Batches API travels with a label chosen by the calling program, such as "request-2", and that label later identifies the prompt's result. In the Anthropic Rust SDK the label is the `custom_id`, while the request's settings sit in a `BatchCreateRequestParams`. The type that joins the two into a single batch entry is `BatchCreateRequest`.

```rust
let params = BatchCreateRequestParams::builder()
    .model("claude-opus-5-6")
    .messages([MessageParam::user("Summarize Macbeth")])
    .max_tokens(16000)
    .build();
let entry = BatchCreateRequest::builder().custom_id("request-2").params(params).build();
```